**Briefing: the numbers on Page 1 of an initiating-coverage report**

The report template in the initiating-coverage skill, which belongs to the equity-research plugin in Anthropic's `anthropics/financial-services` repository, gives Page 1 of an initiation report two blocks of structured data: a rating box and a metrics table.

**Rating box.** Located in the top left corner, it holds six items. These are the Rating (OUTPERFORM, NEUTRAL and UNDERWEIGHT are the examples given), the Price with its date, the Target Price, the 52-Week Range, the Market Cap and the Enterprise Value. The last two are expressed in billions of dollars.

**Metrics table rows.** The financial and valuation metrics table at the bottom of the page has nine rows:

1. Revenue ($M)
2. Revenue Growth (%)
3. Gross Margin (%)
4. EBITDA ($M)
5. EBITDA Margin (%)
6. EPS ($)
7. P/E (x)
8. EV/Revenue (x)
9. EV/EBITDA (x)

EBITDA stands for earnings before interest, taxes, depreciation and amortization, EPS for earnings per share, P/E for price-to-earnings and EV for enterprise value. Units differ between the two blocks: the table reports Revenue and EBITDA in millions, while the rating box uses billions.

**Metrics table columns.** Five years are covered, with these headings:

```
[Year-3]A   [Year-2]A   [Year-1]A   [Year]E    [Year+1]E
```

The first three columns are historical, and the final two are projections for the current year and the following one. An "A" suffix marks an actual or historical year, and an "E" suffix marks an estimated or projected year. The current year therefore counts as an estimate.